**Why a finished slide deck needs a second API call**

When Claude makes a PowerPoint deck with an Agent Skill, the Messages API call is only the first half of the job. The deck is created during code execution, and the application must then use the Files API to download its content before saving or processing it. The same holds for Excel, PDF and Word output. What connects the two calls is an identifier that the response includes once for each created file, named `file_id`.